Claude Models on Google Cloud (Anthropic managed) is billed through Google Cloud, although Anthropic operates the service. Billing comes on a single Google Cloud invoice, and Claude usage draws down the customer's existing Google Cloud commitment. Anthropic's October 22, 2026 announcement lists billing and "commitment retirement" alongside Google Cloud IAM credentials as the Google Cloud elements of the offering.